# Side by side: three shapes of entry in the Claude API `tools` parameter

Client tools all go in the top-level `tools` parameter of a Claude API request, but an entry can take one of three shapes.

| | User-defined tool | Anthropic-schema tool | Client toolset |
| --- | --- | --- | --- |
| Examples | `get_weather`, `get_stock_price` | bash tool, text editor tool | computer use, browser use |
| How it is declared | `name`, `description`, `input_schema`, optional `input_examples` | a date-versioned `type` | one entry with no `name` |
| What the entry covers | one tool | one tool | a fixed set of member tools |

**User-defined tools** are fully described by the developer. The `name` may use letters, digits, underscores and hyphens, from 1 to 128 characters, as the pattern `^[a-zA-Z0-9_-]{1,128}$` requires. The `description` is plain text, and `input_schema` is a JSON Schema object.

**Anthropic-schema tools** are selected by a `type` value that includes a date version. The fields each one accepts are particular to that tool, so the fields of the bash tool shouldn't be assumed to match those of the text editor tool.

**Client toolsets** declare several member tools at once, and the membership is fixed.

The shape also decides where optional properties sit. Any single tool definition can carry optional properties, among them `cache_control`, `strict`, `defer_loading` and `allowed_callers`. A toolset splits them across two levels: `cache_control` and `allowed_callers` are accepted on the entry as a whole, while `defer_loading` is set member by member. A developer who adds browser use next to a custom lookup tool therefore writes `defer_loading` directly on the lookup tool's definition, but on the individual members of the browser toolset.